Integrate is the fourth step of the Description-Discernment loop in Claude Academy's AI Fluency Framework, where the person applies their own expertise and judgment to work done with Claude. They add their unique perspective, creativity or domain knowledge. They also make the final decisions about what to keep, modify or discard, and they take responsibility for the final output.